**Which host does the Windsor.ai YouTube plugin connect to?**

The host is `mcp.windsor.ai`. The Windsor.ai for YouTube & Video plugin, published in the Claude marketplace by Windsor.ai, includes a connector named Windsor Video, and Windsor Video connects to that address. The plugin bundles the connector with other components: `video-get-started`, which handles setup including signing in to the Windsor.ai video MCP server; `video-insights` for reporting; the `/channel-report` and `/competitor-channels` commands; and `video-analyst` for multi-step analysis of your YouTube channels.